The initiating-coverage skill's quality checklist, in the equity-research plugin of Anthropic's anthropics/financial-services repository, lists two deliverables for an initiation of coverage: a DOCX report file and an XLS financial model file. Both have to be created, and both have to follow a set naming pattern, where the bracketed parts stand for the company and the date:

```
[Company]_Initiation_Report_[Date].docx
[Company]_Financial_Model_[Date].xlsx
```